**Compaction or context editing? I don't know which one I need for a long coding session.**

Decide by what you want to remove. To replace older turns with a summary while recent turns keep their thinking, use on-demand compaction, in which the Claude API writes the summary for you. It returns a compaction block. Make that block the first item in `messages`, then remove the messages it summarizes. On models with preserved thinking, such as Claude Opus 5.6 and Claude Haiku 5.5, the recent turns' thinking is kept only under on-demand compaction's conditions for kept thinking, so check that you meet them.

If the bulk is old tool output, such as test logs or file reads, and you want that cleared instead, use context editing.